Suppose a wedding-photo album service paused automatic file deletion for 20 days while it sorted out a rollback of self-hosted Claude Managed Agents. Its developer assumes that switching deletion back on gives every session a fresh 7-day countdown, which would leave time to collect some unfinished layout files.

No fresh countdown starts. Idle cleanup, the feature that deletes a session's `/workspace` files after a set idle time, treats the days when it was off as idle time too. A session untouched for those 20 days is already beyond a 7-day limit, and every session in that position can lose its `/workspace` files within minutes of the limit being applied.

She therefore copies the layouts and anything else she wants first, and puts the limit back afterward. She also confirms that the deployment isn't on 0.17.x or earlier and that her usual idle limit has passed since any restore.